Creating or updating a Space in Dropbox DocSend, or one of its parts, is something Claude can do through a set of named tools. For the Space itself there are `create_space` and `update_space`. Groups have `create_space_group` and `update_space_group`, links have `create_space_link` and `update_space_link`, and folders have `create_space_folder`. These tools belong to the DocSend connector in the Claude marketplace.